A caterer has four groups to contact: strangers, referrals, people she just met with, and past customers who have gone quiet. She wants to know how many emails each group should get and over how long. The outreach-composer skill in Anthropic's Small Business plugin sets a default sequence, a planned series of messages, for each scenario:

- Cold outreach: 4 messages over 3 weeks
- Warm or referral: 3 messages over 2 weeks
- Post-meeting follow-up: 2 messages over 10 days
- Re-engagement of a quiet customer: 3 messages over 4 weeks

These figures are defaults. For the structure of each scenario, the skill tells Claude to read `reference/sequence_patterns.md` when it writes the sequence in Step 3. Under these defaults, her strangers get the most messages and her quiet customers get the longest span.